For Zoom to reach a server built on Zoom Rivet, the Node.js framework for Zoom integrations, that server must start one or more receivers and make one or more webhook endpoints available to Zoom. The Zoom plugin's `rivet-sdk` skill for Claude places this step after handler registration and API call implementation, and gives the endpoint path as `/zoom/events`.